**Our devs already have AWS CLI profiles. How do I point Claude Desktop at one for Bedrock?**

Set `inferenceBedrockProfile`. In Claude Desktop on 3P with Amazon Bedrock, this string key, available since version 1.2581.0, sets the AWS named profile that the app uses for inference credentials. In the in-app configuration window it appears as **AWS profile name** when **Credential kind** is **Cloud vendor profile**, and an example value is `claude-desktop`.

Each device needs AWS CLI v2 and a pushed `~/.aws/config`, which IT can distribute directly. When the session expires, the app runs `aws sso login` for the user. If identity provider sign-in or in-app AWS sign-in is also configured, those take precedence over the named profile, so set `inferenceCredentialKind` explicitly to remove ambiguity.